A successful update of a Claude Managed Agents memory store (a container for agent memories) on Amazon Bedrock answers with the store itself. In the example with HTTP status 200, the editable fields `name`, `description` and `metadata` appear beside `id`, `resource_arn`, `backend`, `created_by`, `created_at`, `updated_at` and `archived_at`, and `type` reads `"memory_store"`. The beta call `POST /anthropic/v1/memory_stores/{memory_store_id}` names this return type `BetaManagedAgentsBedrockMemoryStore`.